**Lots of contractors have commit rights on a repo we want to attach to sessions on self-hosted Claude Managed Agents. Does that give them any influence over the agent?**

It does. An agent can follow skills kept in the `.claude/skills` directory of its session's repositories, so whoever can commit to that directory can give the agent instructions.

The setting `git.repository_skills` (`CMA_GIT__REPOSITORY_SKILLS`) decides whether the server tells the agent to look there, and it's `true` by default. Switching it to `false` removes only that prompt to look. An agent that lists the repository's files may still come across a skill and follow it, so the setting doesn't fully shut out those committers.